Mirela runs a two-person translation bureau and has taught herself enough TypeScript to automate her invoices. Every morning she copies client emails into a chat window by hand, asks for a summary, and pastes the answer into her job tracker. She would like her own script to send the text to Claude directly, but she doesn't know what has to come first.

What she needs is the Claude API, which lets a program send requests to Claude models and receive replies. Before writing any request, a developer gets an API key, the credential for those calls. Keys come from platform.claude.com, the Claude Console. Once Mirela has hers, she stores it in a `.env.local` file rather than in her source code, installs the TypeScript SDK with `npm install @anthropic-ai/sdk`, and can then make a first call with `messages.create`.